**Internal use** marks an AWS account or a Google Cloud project as one that serves you or your team with assistants, coding help, or data analysis. You select it in Anthropic's Verification Portal if the portal asks, during linking, what the account is used for. The selection matters in two ways: some access levels work only with **Internal use**, and you can't edit the answer yourself later, because a change needs Anthropic support.